Claude Code is "an integral part" of MagicSchool's AI Assisted Coding initiative, according to Chris Rohlfs, the K-12 company's Staff Data Scientist for AI Trust, Safety, and Quality. Asked by Anthropic about the engineering team's adoption of the tool, Rohlfs said MagicSchool is focusing on infrastructure that enables and amplifies Claude Code in its development process. He listed four things the company is creating for that purpose: agents, rule sets, skills and plugins.